**Q: Our long-report batch job uses the extended output beta on Claude Sonnet 4.6. I had it in my head that this was a Sonnet-only perk. Do Opus or Haiku models get it too?**

They do. On the Message Batches API, the beta header `output-300k-2026-03-24` allows up to 300k output tokens on models from all three families:

- **Opus:** Claude Opus 4.6, Opus 4.7, Opus 4.8, Opus 5 and Opus 5.5
- **Sonnet:** Claude Sonnet 4.6, Sonnet 5 and Sonnet 5.5
- **Haiku:** Claude Haiku 5.5

Match the exact version before you switch, because support is listed per model, and Claude Opus 5.6, Claude Sonnet 5.6 and Claude Fable 5.2 aren't on this list. The conditions are the ones you already meet on Sonnet 4.6: a batch request plus the beta header.